**When a CLI session can't be sent to Claude Desktop because of the platform**

On Linux, a Claude Code session running in Docker, over SSH, or in the background has no command for moving itself into Claude Desktop. A Linux machine also needs a graphical desktop and Claude Code v2.1.335 or newer, while an ARM64 Windows machine needs v2.1.334 or newer. WSL is excluded too. These are the platform limits of `/desktop`, the Claude Code command for moving a terminal session into the app, which is supported on macOS, Windows, and Linux.